**Registering the Claude Code terminal with Okta**

Some identity providers, Okta among them, match the port of a redirect URI along with the rest of the address. For these, the URI that lets Claude Code sign developers in from the terminal must carry a port number, as in `http://127.0.0.1:53180/gateway-sign-in/callback`. An admin swaps `53180` for the organization's actual port, and writes `localhost` instead of `127.0.0.1` if that is the configured host. The two values come from the **Redirect port** and **Redirect host** settings of an organization that uses the Enterprise Admin Console.